Keeping Claude Enterprise consumption under control starts with having the right role. An Owner or a Primary Owner qualifies, and so does a custom role whose Billing permission is "Can manage". That person opens Organization settings > Usage and configures spend limits, the feature that caps spending on usage. The steps are the same whether the organization is on a self-serve or a sales-assisted Enterprise plan.